**Prefix checks by platform**

Prefix checks on thinking blocks apply to requests that return Claude's thinking to models with preserved thinking, and they are marked stable on seven platforms:

- Claude API
- Amazon Bedrock
- Amazon Bedrock (bedrock-runtime)
- Claude Platform on AWS
- Claude Models on Google Cloud (Anthropic managed)
- Claude Models on Google Cloud (Google managed)
- Microsoft Foundry